**Q: I'm running the claude-cookbooks research agent on Modal with no gateway in front. I gather `AGENT_AUTH_TOKEN` blocks strangers but doesn't separate one caller's sessions from another's. Have I got that right?**

You have. Setting the optional `AGENT_AUTH_TOKEN` environment variable on the research-agent server in `claude_agent_sdk/hosting/` makes the `/sessions/*` routes require this header, while `/health` stays open:

```
Authorization: Bearer <token>
```

Your situation is the one it is meant for: the hosting README says to set it when there is no gateway, as in Tier 2, where Modal hands out a public tunnel. The README also calls it "the minimal stand-in, not a replacement", because it does not scope session_ids to callers. A proper gateway both authenticates callers and forwards only the session_ids that belong to each one.